When Kubernetes needs to know whether a pod running Claude Code's self-hosted Agent Proxy is ready, a readiness probe answers the question. In the example Deployment, that probe is an `httpGet` on port 8081 with `timeoutSeconds: 5`. Port 8081 is the proxy's health listener, opened by setting `SELF_HOSTED_AGENT_PROXY_HEALTH_ADDR` to `:8081`. The path that the probe requests is `/readyz`, which belongs under `readinessProbe` and should not be used under a liveness probe.